A car-rental group has a booking bot, a damage-report helper and a fleet dashboard, all sending some Claude requests at the premium, quicker setting. One engineer proposes shipping every response's metadata into a shared spreadsheet so that management can see the company-wide spend.

Two different tools on Claude Platform cover the two levels of this question about fast mode (`speed: "fast"`). The `usage.speed` field belongs to a single Claude API response and says whether that one request ran at `"fast"` or `"standard"` speed. It suits debugging one booking conversation or tagging one log line.

The company-wide view has its own source: the Usage and Cost Analytics API tracks fast mode usage and costs across the organization. Management's report should draw on that API, while each app keeps reading `usage.speed` when it needs to know about an individual call.